Failure re-runs at higher effort work like this on the Claude API: every task goes through at a low `output_config.effort` level (the thinking and tool-call depth control, on models that expose it), and only the tasks flagged as failed go through again at a higher level. The flag has to come from tests, a checker or a validator. Pick the technique for its saving and not for better quality, and include two items in the calculation: the checker's cost and the doubled wall-clock time on failed tasks.